A wealth adviser has a finished cash flow valuation of a consumer goods company and wants to test whether the answer is reasonable before discussing it with anyone. The DCF command in the financial-analysis plugin of Anthropic's anthropics/financial-services repository includes a step for this. After the discounted cash flow (DCF) model is complete, it tells Claude to validate four things:

1. The EV/EBITDA implied by the DCF (enterprise value over earnings before interest, taxes, depreciation and amortization) against the peer median.
2. The implied P/E, or price-to-earnings ratio, against the peer median.
3. Terminal value as a percentage of enterprise value, which the command says should be 50-70%.
4. The growth embedded in the valuation against peer growth rates.

Three of the four checks compare the model with the comparable public companies that the command has Claude analyze earlier in the workflow.